**You cannot read where a pin came from**

Inspecting a Claude Enterprise plugin tells you that it is pinned to a version, but nothing in the Plugins API shows whether that pin was last set by your code or in claude.ai. Skipping the promote step because the right version is already live is therefore unsafe for a pipeline that should control releases. Set the served version each time the pipeline runs. A successful call makes the pin API-set again and cancels any wait on a version held for scanning. The call is `POST /v1/organizations/plugins/{plugin_id}`.